**Q: I'm wiring up the advisor in Claude Managed Agents and was planning to treat whatever it delivers as ordinary readable text. Safe assumption?**

Not in every case. The advisor, a model that a session can consult in the middle of a turn, has two forms of delivery: plaintext and redacted. Plaintext is only one of the two, so code that handles advisor delivery should allow for the redacted form as well.

The other term to know is consultation threads, which the advisor feature uses for its consultations. Both concepts come into play once you enable the advisor inside the `multiagent` configuration:

```
advisor: {type: "enabled", model}
```

In that setting, `model` names the model that acts as the advisor.